Someone who holds exports and someone who prefers the official Google Analytics 4 (GA4) and Google Search Console APIs can turn to the same plugin, because its listing offers both routes. Users can either draw on those APIs or work from the exports. The plugin, found in the Claude plugin marketplace, is Analytics & Search Console Skills from Automations.app.